A legal team at a retailer faced a mixed pile: a dozen NDAs, a long vendor contract, a software subscription, and a marketing director who wanted the findings in business terms.

The Commercial Counsel plugin in Anthropic's claude-for-legal repository has a skill for each item. The nda-review skill does fast GREEN/YELLOW/RED triage so that legal only reads the NDAs that need it. The vendor-agreement-review skill runs a full analysis of where a contract deviates from the playbook, the team's recorded positions, and includes redlines. The saas-msa-review skill is a subscription-specific overlay covering auto-renewal, price escalation, data exit and SLAs. For the marketing director, stakeholder-summary produces a two-paragraph business translation of a legal review.

A vendor agreement, NDA or SaaS subscription can be submitted with `/commercial-legal:review [file]`. Each output is a draft that a lawyer reviews before deciding.